**Upgrade plan: taking a Claude Haiku 4.5 desktop agent out of beta**

Suppose an application drives a desktop through the computer use tool with Claude Haiku 4.5, and its maintainers want a model whose support is not in beta.

1. **Confirm the current status.** Claude Haiku 4.5 computer use is beta on every platform that lists the tool. It uses the `computer_20250124` tool version with the `computer-use-2025-01-24` header. A beta header opens experimental features and new model capabilities ahead of their arrival in the standard API. Changing clouds does not change the status; on Microsoft Foundry (hosted on Azure), Haiku 4.5 is the sole beta entry.

2. **Skip the other beta models.** Claude Opus 4.7, Opus 4.6, Opus 4.5 and Sonnet 4.6 share beta status with Haiku 4.5 on the Claude API, Google Cloud (Anthropic managed and Google managed), Microsoft Foundry (hosted on Anthropic), Amazon Bedrock (bedrock-runtime) and Claude Platform on AWS. Amazon Bedrock's beta list holds just Opus 4.7 and Haiku 4.5.

3. **Pick a target that every platform marks as available.** Six models qualify: Claude Opus 5.5, Opus 5, Opus 4.8, Sonnet 5.5, Sonnet 5 and Haiku 5.5. They are available on the Claude API, both Google Cloud offerings, both Microsoft Foundry hostings (Anthropic and Azure), Amazon Bedrock, Amazon Bedrock (bedrock-runtime) and Claude Platform on AWS.

4. **Move to the toolset along with the model.** Declare this entry in `tools`:

```json
{"type": "computer_toolset_20260801"}
```

Changing only the model name is risky, because some models, such as Claude Opus 5.5 on the Claude API, accept only the toolset and return a 400 error for earlier versions.